At a print shop, the agent preparing brochure files asked for approval to use a tool at the very moment the network went down. The PHP app reconnected cleanly, but the job has not moved since.

This is a pitfall of reconnecting to Claude Managed Agents sessions. The paused call now appears only in the listed history, not as a new event to handle. Any `ask` there with neither a confirmation nor a result still needs an allow or deny answer, exactly like a paused call arriving live.

```php
use Anthropic\Beta\Sessions\Events\ManagedAgentsUserToolConfirmationEventParams;

// $event is the unanswered agent.tool_use or agent.mcp_tool_use event
$client->beta->sessions->events->send(
    $session->id,
    events: [
        ManagedAgentsUserToolConfirmationEventParams::with(
            result: approve($event) ? 'allow' : 'deny',
            toolUseID: $event->id,
        ),
    ],
);
```

The shop writes `approve()` itself, asking a person or applying a rule, and denies when nobody is watching. PHP SDK 1.0.0 or later is required for this form.